Connections to a Linked billing app (Claude Platform OAuth, beta) depend on the test user who approved them: take that person off the **Test users** list and every one of their connections ends. While a change to a live app is under review, the affected set can include a connection to a customer's organization. New requests that bill those organizations typically stop within about 10 seconds.